Access Transparency and CMEK (customer-managed encryption keys), when both are enabled, give an organization two records with separate roles. The Access Transparency feed, read through the Compliance API Activity Feed, is the per-access record of human reads by Anthropic personnel. The cloud key management service (KMS) audit log (CloudTrail, Cloud Audit Logs, or Azure Monitor) independently confirms patterns of key usage. Expecting the two to match entry for entry is a mistake, since short-term key caching means a read may have no distinct decryption entry.